Rosa runs a small bakery and uses Claude without paying for it. She has only ever opened it in a browser, and she wonders whether installing it on her laptop and phone means buying a subscription first.

It does not. The Claude apps for desktop and mobile are available to every plan type: Free, Pro, Max, Ultra, Team, and Enterprise. Rosa can install the desktop app and the mobile app while staying on the Free plan.

One condition applies. Some features inside the apps are only available to paid plans, so having the app installed does not unlock everything in it. Chat works on all plans, Free included, while Claude Code and Claude Cowork require Pro, Max, Ultra, Team, or Enterprise.